**Is there an official course for learning to build apps on Claude's API? I'd rather follow something structured than hop between blog posts.**

Yes. Claude Academy has a course named "Building with the Claude API". It opens with the basics of accessing Claude with the API, then moves to prompt evaluation and prompt engineering techniques. The middle of the course handles tool use with Claude, RAG (Retrieval Augmented Generation) and agentic search, and a module on features of Claude. Later modules teach the Model Context Protocol (MCP), Anthropic apps (that module is titled "Anthropic apps - Claude Code and computer use"), and agents and workflows. A final assessment comes after those nine topic modules.